Two hundred event programs were already printed when Amara, a conference organizer, spotted a wrong session time in text that she had drafted with Claude. Since then she has compared every schedule with the master calendar before sending anything out, and she is curious whether others changed their routines the same way.

"Anthropic Education Report: How people check Claude's work" describes this pattern. It finds that errors caught too late spur new discernment habits. Discernment is one of the four Ds of the AI Fluency framework, and the report asked 129 Claude Academy participants what it looks like when they work with Claude. Amara can read the report in Claude Academy's "Collaborating with AI" collection.